**Finding out that a fallback shrank the context window in Claude Code**

Falling back to another model can cut the context window from 1M to 200K tokens. Since September 30, 2026, when version 2.1.286 was released, Claude Code has reported that drop when it happens, and it does so in two places: the notice shown for a model fallback and the autocompact-thrashing error.